**Q: Can a Ruby script raise Claude's output limit and add a second question halfway through a tool conversation, while the SDK keeps doing the bookkeeping?**

Yes, by stepping the Ruby SDK's beta tool runner with `next_message`. When that method returns, the turn's assistant message and tool result are already appended. In the gap before the next step, `feed_messages` injects a follow-up without taking over history, and `runner.params.update(...)` changes request parameters in place.

```ruby
message = runner.next_message
runner.feed_messages({role: "user", content: "Compare that with Denver."})
runner.params.update(max_tokens: 2048)
runner.run_until_finished
```

Pass messages to `feed_messages` as separate arguments, because it takes a splat and not an array. The rule differs inside an `each_message` or `each_streaming` block, where calling `feed_messages` takes over history and the runner skips its automatic append for that turn.